A florist planning a month of Mother's Day posts worries that an assistant might push something live before she has had a last look, perhaps with a price she later decides to change. The social-content-engine skill, part of Anthropic's Small Business plugin in the anthropics/knowledge-work-plugins GitHub repository, is written against that outcome. It tells Claude that a social post is staged and never published. Staging means placing the post in a schedule, either as a scheduled post in the HubSpot campaign queue or as a row in a scheduling CSV, instead of sending it out immediately. The rule holds on both paths. Its purpose is that the business owner controls go-live and can still cancel or edit a post, so the florist can fix the price or drop the post beforehand.